Amara teaches an evening programming course for adults changing careers, and next term includes a unit on the Solana blockchain. Before she mentions any add-on for Claude to her students, she wants a short, accurate statement of what it claims to offer.

For the Helius plugin, the Claude marketplace listing gives that statement in one line: "Build on Solana with Helius — live blockchain tools, expert coding patterns, and autonomous account signup". The listing therefore names three things. The first is live blockchain tools, the second is expert coding patterns, and the third is autonomous account signup. All three are offered for building on Solana.

On her handout, Amara copies the three items and labels them as the listing's own description of the plugin. She adds the address, claude.com/marketplace/plugins/helius, so that students can read the Helius entry themselves.